**Human-in-the-loop review in MCP sampling with tools**

Human-in-the-loop review appears at four points in the example flow of Model Context Protocol (MCP) sampling with tools, in which a server obtains LLM generations through a client that declared `sampling.tools`. The client presents the initial request for the user to approve or modify, the LLM's tool calls for review, the continuation carrying tool results for approval, and the final response for approval before it goes to the server. There SHOULD always be a human able to deny sampling requests. Sampling is deprecated as of protocol version `2026-07-28`, and new implementations SHOULD NOT adopt it.